A logistics company's endpoint team looks after several hundred engineer laptops. Tomás, who runs the team, has been asked to make the Claude Code command-line tool on all of them sign in through the company's new Claude apps gateway. His first draft was a wiki page asking each engineer to paste some settings by hand.

Claude Code's managed settings fit this job. An administrator connects the Claude Code CLI to a Claude apps gateway by deploying a file named `managed-settings.json` to each device, typically via the organization's MDM (mobile device management) platform. Tomás puts the login keys, `forceLoginMethod` and `forceLoginGatewayUrl`, in that file and ships it. If his team also delivers settings through Group Policy on Windows or a configuration profile on macOS, Claude Code ignores most keys in the file by default, so the keys must go in that policy or profile too.